**Worked example: checking what one customer owes with the Sequence connector for Claude**

Suppose a member of a finance team wants to know whether a particular customer has unpaid invoices and whether any of them have been adjusted. The Sequence connector for Claude, described in the Claude marketplace as "Billing, invoicing, and revenue data tools for Sequence," is meant for questions like this one. It gives Claude access to the team's Sequence billing and revenue data, so the question can be asked in ordinary words instead of being answered by moving through dashboards and exports.

The question has three parts, and each matches one of the connector's features.

First, the customer has to be identified. The connector can find customers along with their aliases and pull account details for context. Tools in this area include `getCustomer`, `listCustomers` and `listCustomerAliases`.

Second, the invoices have to be reviewed. Invoice tracking in the connector is aimed at finding revenue that is outstanding or overdue, and its tools include `getInvoice`, `listInvoices` and `getOutstandingInvoices`.

Third comes the question of adjustments. The connector can check credit notes and adjustments alongside the invoices that they relate to, which lets the two be read together. Two tools handle credit notes: `getCreditNote` and `listCreditNotes`.

The team member could put all three parts into one plain-language request to Claude, such as: "Find this customer, including any aliases, show which of their invoices are outstanding or overdue, and list the credit notes related to those invoices."